A support engineer at a travel startup is puzzled. The capability data said a Claude model accepts the setting that turns thinking off and returns progress updates between tool calls as thinking blocks, yet his request was still refused.

The setting is thinking type 'between_tools', reported by the `between_tools` key in the Claude Models API's `ThinkingTypes` object. That key is false exactly when a request that sends 'between_tools' gets a 400 from that model. A true value does not guarantee that every such request succeeds: a request sending 'between_tools' can still be rejected for another reason, such as an effort level the model does not allow with thinking off.

His next step is to look beyond the thinking type, starting with the effort level that the refused request set.